Someone about to forward a filtered TRES Finance ledger link to a customer needs a way to check it first. For that reason the message delivering the link names the encoded filters and the organization subdomain in the address, and it sets the URL apart on a separate line for copying. One sample handoff begins "Built for org `<subdomain>`: filters are platform=ethereum, activities=SPAM". This format is what tres-ledger-link, a skill in the TRES Finance plugin for Claude Code, instructs Claude to follow.